A commit that adds a text-to-SQL notebook to anthropics/claude-cookbooks could carry the message `feat(skills): add text-to-sql notebook`, where `feat` is the type, `skills` is the scope and the rest is the subject. Other changes take a different type: fix, docs, style, refactor, test, chore or ci. The general pattern, `<type>(<scope>): <subject>`, is the conventional commits format, which the Claude Cookbooks contributing guide asks contributors to follow.